The zoom-oauth skill in the partner-built Zoom plugin (anthropics/knowledge-work-plugins) gives developers who need to secure a Zoom OAuth implementation three measures to follow. PKCE (Proof Key for Code Exchange) provides security for public clients, those that cannot keep secrets. The state parameter supplies CSRF (cross-site request forgery) protection. Token encryption at rest protects stored tokens, and the skill shows it in its User OAuth MySQL example.